**Q: I'm new to operating Claude Code self-hosted runners. Claude isn't answering, and the runner log has `SSE connect failed (` followed by some text. How do I read it?**

The line concerns the session's event stream, the open response that carries messages from Anthropic. Read what follows the parenthesis:

- **`SSE connect failed (HTTP` and a status code:** check the proxy's own log. If the proxy answered the request itself, let the request through it.
- **`SSE connect failed (no response in 30s)`:** check that the proxy forwards the request, passes headers and data as they arrive, and doesn't drop the connection.
- **Any other text:** the text in the parentheses is the error. Look for the same connection in the proxy's log.

This assumes Claude Code v2.1.287 or later at the default `--log-level info`. Self-hosted environments are in public beta on Team and Enterprise plans.